**Strict tool use**

Strict tool use is a Claude API feature that makes Claude's tool calls follow the schema you wrote for a custom tool. You enable it by adding `strict: true` to the tool definition. A custom tool is one you define yourself with a name, a description, and an `input_schema`. This JSON definition turns the feature on for a `get_weather` tool:

```json
{
  "name": "get_weather",
  "description": "Get the current weather for a given location.",
  "strict": true,
  "input_schema": {
    "type": "object",
    "properties": {
      "location": {
        "type": "string",
        "description": "City and state, e.g. San Francisco, CA"
      }
    },
    "required": ["location"]
  }
}
```